**Q: Are there real numbers showing that rewriting tool definitions matters, or do you need a different model to get better tool choice?**

A Claude Academy demo on tool use with the Claude Messages API measured a large gain with no model change. It was recorded in September 2026 on Claude Sonnet 5 (`claude-sonnet-5`) and followed Meridian, a fictional engineering consultancy with an internal assistant for project, permit and billing questions.

The same 30 questions, each labeled with the right tool calls, were run with two sets of tools:

- Six thin tools with one-line descriptions scored 14/30 (47%).
- Three consolidated tools with rewritten definitions scored 26/30 (87%).

The rewrite merged four overlapping project tools into `lookup_project_status`. Results may differ on newer models.